To stop a solar-panel quoting assistant from going mute during roof-shading calculations, a developer rigged a timer that posts canned "still working" lines. Customers' actual questions go unanswered until the calculation ends.

Async tools in Claude Managed Agents (beta) replace that workaround. The agent writes short scripts that call its tools, a script waits for the result, and the conversation goes on. Three things are needed:

1. Send the required beta header `managed-agents-2026-04-01`.
2. Set this field when creating the session:

```json
{"async_tools": {"type": "enabled"}}
```

3. Use a model that the platform lists for the feature. Claude Sonnet 5.5, for example, is listed on the Claude API, Claude Models on Google Cloud (Anthropic managed), and Claude Platform on AWS.

The setting applies to that one session. The client must also answer each tool call that waits on it when the call's event arrives.